**Q: I keep finding NaN values in the AnnData object I'm preparing for scvi-tools. What do they mean, and what am I supposed to do about them?**

NaN entries are missing values. That is the cause given in the troubleshooting table of the scvi-tools data preparation reference, which belongs to Anthropic's Bio-Research plugin in the anthropics/knowledge-work-plugins repository. Its solution is "Filter or impute": either remove the missing values from the data, or fill them in with estimates. The table names both options without picking one over the other or prescribing a method. Keep in mind, whichever route you take, that the same reference requires raw integer counts in `adata.X` or `adata.layers["counts"]`.